Marta organizes an international trade conference. She asks her contractor for a Zoom-based app that broadcasts sessions live, collects audience questions and offers spoken translation into other languages.

The contractor checks the singleton hierarchy guide in the partner-built Zoom plugin, found in Anthropic's knowledge-work-plugins GitHub repository. The Zoom Windows Meeting SDK arranges its features as a tree of singletons, and each of Marta's three features is one step below `IMeetingService`. Starting a live stream goes to `IMeetingLiveStreamController`, adding Q&A questions goes to `IMeetingQAController`, and enabling interpretation goes to `IMeetingInterpretationController`.

One condition applies to all three: the guide places them among the Windows-only controllers, the group marked `#if defined(WIN32)`, not among the cross-platform controllers available on all platforms. The contractor tells Marta that these three paths are for the Windows build.